**Review checklist for PHP and Ruby pull requests that list Admin API resources**

Web teams often add an "organization members" screen backed by the Claude Admin API. A reviewer can apply these checks to any such change. The Admin API is in SDK releases from August 26, 2026 on.

☐ **The call passes `limit` by name.** PHP code reads `$client->beta->organization->users->list(limit: 10)`. The Ruby equivalent is `client.beta.organization.users.list(limit: 10)`.

☐ **Single-page access is intentional.** In PHP, `->getItems()` gives the contents of one page. In Ruby, `.data` does the same. Either suits a widget that previews a few members. Neither suits a search box, a total or a synchronization job, because members on later pages never appear.

☐ **Complete listings use the auto-paging helper.** Look for `.auto_paging_each` in Ruby and `->pagingEachItem()` in PHP.

☐ **The PHP dependency is new enough.** `->pagingEachItem()` requires PHP SDK 0.55.0 or later, so the version constraint must guarantee it.

☐ **Ported code uses the target language's helper.** Snippets copied from another service carry that SDK's idiom, and each SDK walks all pages differently:

| Origin of the snippet | How it reads every page |
| --- | --- |
| Python | iterating over the returned iterator |
| TypeScript | `for await` |
| C# | `page.Paginate()` |
| Go | `ListAutoPaging`, then `.Next()` / `.Current()` |
| Java | `.autoPager()` |
| Rust | `.auto_pager()` |

Any of these becomes `->pagingEachItem()` in PHP and `.auto_paging_each` in Ruby. A Rust snippet that ends in `.await` fetched only one page, which makes it the counterpart of `->getItems()` and `.data`.